A Claude Managed Agents (beta) session can be left `idle` on a self-hosted environment after its worker claimed a work item and failed it, as happens with a memory-store mount error. Getting another attempt requires putting the work back in the queue, so that the next worker to claim it tries again. The event that does so is `user.interrupt`. This case is an exception, since interrupting a thread idle with `end_turn` or `budget_reached` does nothing.